`last_seen_event_ts` is a value that the Zoom plugin's distributed meeting fallback architecture (anthropics/knowledge-work-plugins) recommends persisting, together with a meeting's status transitions, in order to handle webhook events that arrive out of order. The architecture pairs this with monotonic transition guards, which are checks that stop a status from moving backward. Its example is that a meeting must not go `ended -> in_progress`.